A subtitling agency wants to freeze a job's row in its ledger once the agent has finished translating a season's captions, but the developer fears a later update will overturn the final state. With dynamic workflows in Claude Managed Agents (beta), each such job is a workflow run, and `workflow_run.status_ended` is always its last status event. The event carries the `workflow_run_id` and a `result` in one of these shapes:

```json
{"type": "completed"}
{"type": "stopped"}
{"type": "error", "error": {"type": "...", "message": "..."}}
```

The ledger should switch on `result.type` first. `completed` means that the workflow finished, which is no sign that the work passed. `stopped` means that the agent stopped the run or the session was archived, and the event doesn't say which. `error` means that the run couldn't finish, and only this shape has `result.error`. The set of types can grow, so an unknown one counts as a run that ended some other way.